Re-explaining the same task to a coding agent in each editor or terminal is the problem that one Claude marketplace product says it avoids. According to its listing, sessions and context carry over as a developer moves between VS Code, JetBrains, the command line and the Kilo Desktop app, so the task only needs describing once. The AI coding agent making this claim is Kilo by Anaconda.